**Q: I'm writing a strict parser for Claude's `input_transformations` array and plan to throw on anything outside my enum. Reasonable?**

Make it tolerant instead. That Messages API field, available with the beta header `thinking-binding-controls-2026-08-01`, reports thinking blocks affected by the preserved-thinking checks, and later checks add new values. Ignore any entry whose `type` or `reason` you don't recognize. In Python, working on the response body parsed into a dict:

```python
KNOWN_TYPES = {"thinking_dropped", "thinking_mismatch_allowed"}
KNOWN_REASONS = {"prefix_binding_mismatch", "model_binding_mismatch",
                 "organization_binding_mismatch"}

entries = [e for e in body.get("input_transformations", [])
           if e.get("type") in KNOWN_TYPES and e.get("reason") in KNOWN_REASONS]
```

A parser that raises on unknown values would start failing on valid responses once a new type or reason appears.